**Does `claude plugin validate` look at the MCP servers in my Claude Code plugin too? I thought it only read plugin.json's own fields.**

It does check them, provided you're on Claude Code v2.1.281 or later, which the MCP checks require. The command examines every MCP server entry the plugin declares, in any of three places: the `.mcp.json` file, a `.json` file named by the manifest's `mcpServers` key, or inline in `plugin.json`.

You run it the usual way, against the plugin directory:

```bash
claude plugin validate ./my-plugin
```

The MCP checks produce both errors, such as an invalid remote `url`, and warnings, such as a header value resembling a literal credential.